**Q: I tidy up conversation history before each new turn. Is it fine to trim or rewrite the thinking blocks that Claude Fable 5 returned?**

Leave them as they are. The guidance at the June 9, 2026 launch of Claude Fable 5 and Claude Mythos 5 was to pass thinking blocks back unchanged in multi-turn conversations on the same model. Thinking blocks are the parts of a response that correspond to the model's thinking, as distinct from its answer.

Both models launched with adaptive thinking always on and `thinking.display` defaulting to `"omitted"`, so the blocks may not show readable text. Have your cleanup step skip them and send them back exactly as received when the conversation continues on that model.